**If my eval attaches a PowerPoint deck, what will a reviewer see in the claude-api skill's full report viewer? And does HTML output run right in the page?**

A deck appears as a download chip, and HTML is sandboxed. The full viewer (`build-report.mjs`) picks its display from each attachment's `kind`:

- `image` and `svg` render inline.
- `html` goes in a sandboxed, scrollable iframe.
- `pdf` opens in the browser's native viewer.
- `json` and `text` appear in a `<pre>` block.
- Anything else, kind `file` (docx, pptx and so on), becomes a download chip.

Each one has a Hide/Show toggle. Files larger than about 2 MB stay as download links instead of being inlined. The lite report has none of this rendering.